Cyber.AI is Accenture's agentic security platform. It connects assets, identities, threats, and controls into a single operational model, and Claude Opus reasons across that model. Detection, prioritization, and remediation run as a continuous loop. Anthropic described Cyber.AI in its May 21, 2026 article among the partner offerings aimed at closing the gap between finding and fixing vulnerabilities.